Sampling parameters can get a request to Claude Sonnet 5.6 (`claude-sonnet-5-6`) rejected with a 400 error. These are the options in a request that influence how the model picks each next token as it generates text. Anthropic cites them as one example of a setting that can trigger the error on this model, next to prefill and forced tool use. The details belong to the "Request requirements" of the Claude Sonnet 5.6 migration guide, found at https://platform.claude.com/docs/en/models/sonnet-5-6/migration-guide#request-requirements, which is the place to check before including them in a call.